**A follow-up question that wipes out earlier reasoning**

Suppose a chat has several assistant replies, each with a thinking block (Claude's reasoning), and the user types one more question. If every one of those blocks disappears and cached messages miss from the oldest block forward, the model is stripping earlier thinking. Claude Haiku 4.5 does this by default, as do Claude Sonnet 4.5, Opus 4.1, Opus 4 and Sonnet 4 on platforms that still serve them. The typed question set it off because it is a user message and not a tool result. Claude Opus 5.5, by contrast, keeps thinking from all earlier turns by default.